One response from Claude names a launch date for a product, and a second response to the identical prompt names a different one. Such disagreement could be a sign of a hallucination, a statement that is false or out of line with the supplied context. Deliberately repeating a prompt several times and setting the outputs side by side to look for these conflicts is the advanced technique called best-of-N verification. It does not catch everything, so validation remains necessary for high-stakes decisions.